To start a discounted cash flow valuation, a user needs to say which company to value and how its revenue should grow. A ticker symbol or the company's name covers the first need. Revenue growth rates across the projection period cover the second, and the phrase "use consensus" is accepted in their place. Those two items are the minimum required inputs of the dcf-model skill, found in Anthropic's anthropics/financial-services repository on GitHub.